The marketing lead at a regional accounting firm has a partners' meeting ahead. The partners will ask how visible the firm is in AI assistants, whether that has moved, how rival firms compare, and what to do about it.

Those four questions match what the Website Auditor plugin on the Claude marketplace says it returns. First comes an AI-visibility score, which concerns how a website shows up in assistants such as ChatGPT, Perplexity, Claude and Gemini. The plugin also reports what changed over time, gives comparisons with competitors, and names specific fixes.

Its tool list includes `get_ai_visibility`, `get_changes`, `compare_competitors` and `get_recommendations`. To get these results for the firm's own site, she needs a Website Auditor subscription, which costs $10/month.